The tenant restriction check in Claude for Government, which compares a user's tenant with the allowlist header added by an agency's proxy, covers every way a user can reach the service:

- the web application, including the tenant and organization admin portals
- the desktop application
- Claude Code
- the Claude for Microsoft 365 add-ins
- direct API calls
- SCIM directory provisioning, the Compliance API and the Analytics API